Several things outlast sandbox deletion when you tear down the OpenShell quickstart for Claude Managed Agents, and each is yours to keep or remove. They are the session, the agent and the environment (both archived in the Console), and the `shs-openshell` image, which `docker rmi shs-openshell` removes. When you are done with the environment key, revoke it in the Console as well. Before any of this, the first cleanup step is pressing Ctrl-C on every `start.sh` process.